The `"disabled"` value of the thinking type switches off Claude's reasoning before an answer in the Claude Messages API, written as `thinking: {"type": "disabled"}`. Only a few models let a developer turn thinking off, so it is not a general option. Lowering effort, the setting that controls how readily and how deeply Claude thinks, is the better first step and should be tried before disabling thinking.